The test account for sign-up from your connector, a feature of the Signing in with Claude beta, is the Claude account that clicks through the **Continue with Claude** dialog box on the connector's test page. It must be able to add connectors. If you can, pick one on a Free, Pro, Max or Ultra plan. An account on a Team or Enterprise plan is a poor fit: the test might be blocked, or it might add the connector for the whole organization.